**Picking a Claude Code version in Windows PowerShell**

A PowerShell user on Windows who wants a particular Claude Code release, or the stable channel, uses a different command from the default `irm https://claude.ai/install.ps1 | iex`, which installs the latest version. For version 2.1.89, the command is:

```powershell
& ([scriptblock]::Create((irm https://claude.ai/install.ps1))) 2.1.89
```

Ending the line with the channel name gives the stable version:

```powershell
& ([scriptblock]::Create((irm https://claude.ai/install.ps1))) stable
```

Both lines run the native installer script, `install.ps1`, as a scriptblock with the desired value at the end.